# Decision guide: reading `actor.type` in the Compliance API Activity Feed

Each entry in the Compliance API Activity Feed has an `actor` object describing who or what acted. Its `type` selects the fields present, so start there.

**Was a claude.ai or Claude Console user signed in?** Expect `user_actor`, with `email_address`, `user_id`, `ip_address` and `user_agent`. Treat it with some caution, because processes that Anthropic runs on someone's behalf can show up under that user's `user_actor` rather than as `system_actor`.

**Had sign-in not finished yet?** Events such as `sso_login_initiated` carry `unauthenticated_user_actor`. The address is in `unauthenticated_email_address`, alongside `ip_address` and `user_agent`.

**Did a customer-issued key call the Claude API or the Compliance API?** That is `api_actor`, identified by `api_key_id`, with `ip_address` and `user_agent`. Compliance API calls produce it whether the key was a Compliance Access Key or an Admin API key.

**Did an organization admin manage users, invites, workspaces or API keys with an Admin API key?** Look for `admin_api_key_actor`, whose fields are `admin_api_key_id`, `ip_address` and `user_agent`.

**Did an identity provider push the change?** Okta, Microsoft Entra ID, JumpCloud and similar providers acting through SCIM directory sync appear as `scim_directory_sync_actor`. It offers `workos_event_id`, `directory_id` and a nullable `idp_connection_type`, such as `OktaSCIMV2` or `AzureSCIMV2`.

**Did it originate at Anthropic?** Two types cover this. `anthropic_actor` means that Anthropic acted on the organization, for example through internal tooling; its `email_address` is always `null` and exists only to match the shape of `user_actor`. `system_actor` means automated background processing with no user or customer credential, and its nullable `service` field names the process when known.